A travel booking bot on `claude-sonnet-5-5` no longer throws errors, yet its logs show thinking blocks being discarded, and the developer wants to know which line of code is responsible. The requests carry the beta header `thinking-binding-controls-2026-08-01`, so each Claude API response includes `input_transformations`, an array that reports dropped or invalid thinking blocks:

```json
{
  "type": "thinking_dropped",
  "path": "messages.1.content.0",
  "reason": "prefix_binding_mismatch"
}
```

The reason `prefix_binding_mismatch` says that content before the block differs from what the block recorded. To locate the difference, the developer takes the `path` of the first such entry and compares `system`, `tools`, and `messages` up to that point with the conversation as it stood when Claude produced the block.

One pattern gives a shortcut. When every thinking block in the conversation is listed, the comparison should begin with `system` and `tools`.